`client.beta.messages.create` is the Python SDK call used for threshold compaction, the beta feature that has the Claude Messages API summarize older context at a token threshold. The call carries the beta header and the `compact_20260112` edit. Appending `response.content` afterward keeps any `compaction` block, which holds the summary.

```python
client = anthropic.Anthropic()

messages = [{"role": "user", "content": "Help me build a website"}]

response = client.beta.messages.create(
    betas=["compact-2026-01-12"],
    model="claude-opus-5-6",
    max_tokens=16000,
    messages=messages,
    context_management={"edits": [{"type": "compact_20260112"}]},
)

messages.append({"role": "assistant", "content": response.content})
```